An optician's chain wants customers to reach staff by text chat or by video call, and perhaps through an automated assistant later. Its Zoom Contact Center administrator, Daniel, has been asked which values the developers need so that each kind of contact is routed to the right place. The contact-center skill in the Zoom plugin, from Anthropic's knowledge-work-plugins repository, lists three variables for routing through entry points:

- `ZCC_CHAT_ENTRY_ID` handles chat entry point routing and is needed for web/chat entry flows.
- `ZCC_VIDEO_ENTRY_ID` handles video entry point routing and is needed for video engagement flows.
- `ZCC_ZVA_ENTRY_ID` handles Virtual Agent entry routing and is optional.

Daniel can collect all three from one location, Contact Center Admin -> Flows -> Entry Points. For chat and video he supplies the first two now, and the Virtual Agent value can wait because it is optional.